**The environment worker as a host for wrapped MCP servers**

The environment worker in a Claude Managed Agents (beta) self-hosted sandbox is the process on your infrastructure that runs the agent's tool calls and posts the results back. It can also serve custom tools that wrap an MCP server. Doing so lets you skip the MCP tunnel, the feature that otherwise controls how Anthropic reaches MCP servers in your network.